Thinking block invalidation on Claude Fable 5.2 (`claude-fable-5-2`) occurs when content earlier in a conversation changes between Messages API requests. Three client actions trigger it:

1. Editing earlier messages
2. Rebuilding `system` or `tools`
3. Compacting the history on the client

The thinking blocks located after the changed content become invalid. A request that returns one of them receives a 400 error. The exception is `prefix_mismatch_behavior` set to `"drop_block"`, under which the API drops the block.